Text returned from a Claude Agent SDK hook callback has two possible audiences, and each has its own field. When the agent's model should receive extra context, the hook returns `additionalContext`. When the person using the application should see a message, the hook returns `systemMessage`. If the agent ignores a note that your hook produced, check whether the note went into the user-facing `systemMessage` by mistake.